**Joining as an attendee compared with starting as host: Zoom Android Meeting SDK variables**

The Zoom plugin, a partner-built Claude plugin in Anthropic's knowledge-work-plugins GitHub repository, includes an environment variables reference for the Android Meeting SDK. Four of its variables concern the meeting and the participant's role, and they apply differently to an attendee who joins and a host who starts the meeting.

| Variable | Purpose | Attendee joining | Host starting |
| --- | --- | --- | --- |
| `ZOOM_MEETING_NUMBER` | Meeting identifier | Required | Required |
| `ZOOM_MEETING_PASSWORD` | Meeting passcode | Conditional | Conditional |
| `ZOOM_ROLE` | Signature role | `0` | `1` |
| `ZOOM_ZAK` | Host authorization token | Not listed for this case | Required |

Both cases need the meeting number, which the reference marks as required for "Join/start". It can be taken from the Zoom invite, the web portal or the Meetings API. The passcode carries a single label, "Conditional", and is found in the Zoom invite details or through the Meetings API.

The cases diverge at `ZOOM_ROLE`. The variable is always required, but its value is `0` for an attendee and `1` for a host. It is not looked up in Zoom, because the app's business logic decides it.

They diverge again at `ZOOM_ZAK`, which the reference marks "Host start". An app that starts a meeting as host needs this authorization token, and it obtains the token through the Zoom REST API token flow.